**Does one fallback mid-thread steer later requests?**

If the request that fell back was a continue request on a Claude API message thread (beta), that fallback doesn't open the roughly one-hour period in which create requests might bypass your requested model. Continue requests aren't subject to that bypass either, even when the period is already running. Two organization or workspace settings remove the behavior entirely: customer-managed encryption keys and zero data retention. The server-side fallback behavior with these limits is called sticky routing.